**Call blocking doesn't replace a careful host list**

An administrator who has turned on call blocking in the self-hosted Agent Proxy for Claude Code still has hosts to exclude by hand. Blocking comes from the `SELF_HOSTED_AGENT_PROXY_BLOCK_DANGEROUS_CLOUD_CALLS` environment variable and is only best effort. With the variable set or empty, sessions acting as the proxy's cloud identity should have no route to shared hosts, services that run commands as the caller, AWS CloudFormation, identity services, or secret and key stores. You close those routes by omitting the hosts from `allowed_hosts` in each `aws_credentials` or `gcp_access_token` entry.